**Am I right that Prosper Global, Save the Children and CARE have a shared project that will use Claude on community feedback?**

Yes. The three organizations make up the Impact Alliance, a collaboration among NGOs, and within it there is a workstream called the CommunityInsights Engine. Nayid Orozco, Prosper Global's AI Solutions and Delivery Manager, told Anthropic that community feedback in this workstream "will be analyzed using Claude." Note the future tense: Orozco described the analysis as something to come. According to Orozco, the CommunityInsights Engine indicates where this work can go beyond Prosper Global alone.